Three workspace actions have the same permanent side effect on Claude Platform and on Claude Models on Google Cloud (Anthropic managed). Attach a customer-managed key, turn off Anthropic Human Review, or turn on the Enterprise Frontier Safeguards (EFS) beta, and Anthropic personnel access to covered data starts being recorded for that workspace, with no option to switch it off. This record is Access Transparency. Where a company offers EFS to its customers, the organization with their traffic follows different rules.